`client.beta.memory_stores` is the Python SDK namespace for memory stores, the public beta feature of Claude Managed Agents that keeps small text documents from one session to another. Its methods create and manage stores and send the `agent-memory-2026-07-22` beta header on their own. If the namespace is missing from the client, the fix is to upgrade to the latest release of the SDK.